**Q: I heard Anthropic released something for financial advisors. What is it, exactly?**

It is called Claude for Financial Advisors, and Anthropic announced on the Claude changelog that it is now available. It takes the form of a plugin for Claude. The plugin packages two things together: a set of advisor skills, and new connectors that link Claude to portfolio platforms, CRMs, and planning tools. The skills handle advisory tasks such as meeting prep and compliance review, while the connectors reach outside services such as Addepar and Wealthbox. Installing the plugin brings both parts as one bundle.